An escape-room company wants to update its puzzle-design agent's older team setup. The developer plans to send the new type and helper list first, assuming that the remaining settings carry over or stay off until a second call.

Neither happens in Claude Managed Agents (beta). Moving from `coordinator` to `multiagent_20261001` replaces the whole `multiagent` block, and any member left out takes its default. Dynamic workflows (background runs of many agents in phases) default to on, so an update with no `workflows` member leaves the migrated agent able to start runs. The complete block goes in one `agents.update()`:

```python
multiagent={
    "type": "multiagent_20261001",
    "subagents": {"type": "enabled",
                  "predefined_agents": [riddle_writer.id, prop_planner.id],
                  "inline_agents": {"type": "disabled"}},
    "workflows": {"type": "disabled"},
}
```

Workflows are disabled in this example because the company chose not to use them. On Amazon Bedrock the move isn't possible, since only `coordinator` is accepted there.